**`BetaManagedAgentsVault`**

`BetaManagedAgentsVault` is the object that represents a vault in the beta part of the Claude API. A vault stores credentials, and those credentials are there for agents to use during sessions. The object appears, for example, as the return value of the beta Archive a Vault endpoint, `POST /v1/vaults/{vault_id}/archive`, where its `type` field has the value `"vault"`.